An agent can stay on a 4-series model or use a 5-series one in Claude Managed Agents (beta). Opus options include `claude-opus-4-5-20251101`, `claude-opus-4-6`, `claude-opus-4-7`, `claude-opus-4-8` and `claude-opus-5-6`. For Sonnet, the choices include `claude-sonnet-4-6` and `claude-sonnet-5-6`. Haiku is available as `claude-haiku-4-5-20251001` and `claude-haiku-5-5`. Supported Fable and Mythos IDs include `claude-fable-5-2` and `claude-mythos-5-2`.